The **Can't access this organization** page, which can appear while connecting a Claude account for Claude Tag (Claude in Slack), has a two-step fix:

1. Read the address after **Signed in as**. When it isn't your work claude.ai account, choose **Sign in with a different account** on that page, sign in with the work account, and select **Connect Claude account** in Slack again.
2. When it already shows your work account, have your Claude admin confirm that you're a member of the organization, then select **Connect Claude account** once more.

The Claude admin manages your organization's Claude account at claude.ai and is often not the Slack administrator.